For `view` on `/memories`, the Claude API memory tool's example reply from the application is a directory listing inside a `tool_result` block. The `content` opens with a header sentence, then gives one entry per line, with a tab between size and path. The tool works with Claude 4 and later models.

```json
{
  "type": "tool_result",
  "tool_use_id": "toolu_01C4D5E6F7G8H9I0J1K2L3M4",
  "content": "Here're the files and directories up to 2 levels deep in /memories, excluding hidden items and node_modules:\n4.0K\t/memories\n1.5K\t/memories/customer_service_guidelines.xml\n2.0K\t/memories/refund_policies.xml"
}
```